How elaborate an interface's code should be depends on the look it aims for. Restraint, precision and careful attention to spacing, typography and subtle details are what a minimalist or refined design requires, while a maximalist design requires elaborate code with extensive animations and effects. Claude is given this rule of matching implementation complexity to aesthetic vision by frontend-design, a skill (a SKILL.md file of task-specific instructions) that appears among the examples in Anthropic's article on how to create Skills, published November 19, 2025.